Rafael already has code that parses the output of tool calls from a weather-modelling MCP server. Now that the server sometimes runs forecasts in the background, he starts drafting a second parser for whatever a finished job might return.

He doesn't need a second one. Under the MCP Tasks Extension (SEP-2663, created 2026-04-27, Final and kept as a historical record, with the current specification authoritative), a task is a handle the server returns so the client can fetch the result later. When the task finishes, `tasks/get` returns a `CompletedTask`:

```ts
export interface CompletedTask extends Task {
  status: "completed";
  result: JSONObject;
}
```

The `result` field has the structure of the original request's result type. A task that came from a `CallToolRequest` therefore holds a `CallToolResult` structure, and Rafael can pass `result` to the parser he already wrote.